**`claude_science` and `office_agents` as `product_surface` values**

`claude_science` is the `product_surface` value that marked Claude Science sessions in the Compliance API local session endpoints after their August 26, 2026 extension. Claude for Microsoft 365 sessions in Excel, PowerPoint, Word, and Outlook were marked by values beginning with `office_agents`, which is a prefix. Transcripts for both products were in beta for Claude Enterprise organizations.